**We blocked Code Mode in server-managed settings, yet one developer on Amazon Bedrock still started it. How?**

That developer probably never received your server-managed settings. A Claude Code user who sets a provider variable such as `CLAUDE_CODE_USE_BEDROCK` in their shell or user settings can launch Code Mode without getting server-managed settings, so a block delivered only that way misses them. Code Mode, the experimental feature where Claude writes JavaScript to make tool calls, supports cloud providers on v2.1.331 or later.

Whenever your users can connect through a cloud provider, deploy the block through MDM or a managed settings file:

```json
{
  "env": {
    "CLAUDE_CODE_EXPERIMENTAL_CODE_MODE": "0"
  }
}
```